**`github_app_installation_linked` and `github_app_installation_unlinked`**

These two identifiers are Compliance API activity types on Claude Enterprise plans. `github_app_installation_linked` is the type for linking a GitHub account to a Claude organization through the Claude GitHub App, and `github_app_installation_unlinked` is the type for unlinking one. The links in question are the ones that Claude Code, Claude Tag, and Claude Security share and that are managed on the Git providers page in organization settings.